"Questioning polished outputs" was one of the habits recommended in Anthropic's February 2026 AI Fluency Index report. When an AI model produces something that looks good, the report advised pausing to ask three questions: is this accurate, is anything missing, and does this reasoning hold up? In its Claude.ai data, polished outputs coincided with lower rates of critical evaluation, even though the same users went to greater lengths to direct Claude's work at the outset.